Connecting to a remote MCP server, a company-deployed server that Claude reaches through the Anthropic MCP connector API, takes three steps:

1. Review the documentation for the specific server you want to use.
2. Ensure you have the necessary authentication credentials.
3. Follow the server-specific connection instructions provided by the company.

After these steps, the server's services and tools are accessible remotely through the MCP protocol.